# Pull request: replace the live summary pane with titles for Claude Opus 5.6

**Why this change is needed**

Our chat client streams Claude API responses with `display: "summarized"` and prints the thinking summary (a condensed version of Claude's reasoning) in a side pane as it comes in. With Claude Opus 5.6 selected, the pane stays blank for the whole reasoning phase and then fills. That behavior is expected. On Claude Opus 5.6, and on Claude Sonnet 5.6 as well, a `thinking` block's summary is delivered once the reasoning in that block has ended. A streaming client gets a stretch with no text, followed by the summary in `thinking_delta` events. Everything else in the response, progress updates included, streams as usual.

**Alternative ruled out**

I looked for a request option that makes the summary stream during reasoning on these two models. None exists.

**What the change does**

For Claude Opus 5.6 and Claude Sonnet 5.6, the client now requests thinking titles with `display: "titles"` in place of summaries. Titles show what Claude is working on, and each `thinking_delta` event that has text carries one title. The pane lists them.

**Remaining summary mode**

Users can still pick summaries in settings. In that mode, reasoning on these two models that is cut off by a refusal, an error, or a limit such as `max_tokens` leaves the block with no summary, whether or not the request streams. The pane previously waited for summary text before clearing its loading indicator. It now clears the indicator when the response ends, even when `thinking` is empty.